Dmitri, who administers Claude for an architecture firm on a Team plan, notices that the joining URL he meant for one project group has been forwarded around the whole office. That URL is the organization's invite link, and Admins and above have two ways to cut it off.

Disabling the link immediately invalidates all existing links, and no one can join via link until it is re-enabled. Regenerating the link creates a new one and immediately invalidates the previous one. Dmitri still wants the project group to join this week, so he regenerates and sends the fresh link only to them. If he wanted to pause link joining altogether, he would disable it.

Anyone who clicks the old link afterward will find that it no longer works and needs to ask the admin for a new one.